**No Kubernetes here, just Compose. How do I kick off a certificate renewal for our Claude Enterprise MCP tunnel, and how will I know whether it did anything?**

From the install's deployment directory on the first host, run:

```bash
docker compose run --rm -T setup renew-cert --output=dir:/data --renew-before=720h
```

The log tells you the outcome. `certificate renewal completed successfully` means that it worked, while `not yet due for renewal; skipping` means that the certificate has more than 30 days left.

Two conditions apply. The server certificate must be one that the setup component issues, and the host must be the first one. An added host, which copies its certificate from the first host, never runs this command; copy the new certificate to it afterward.